ory-build-integration is one of the skills in the Ory Agent Plugin for Claude Code. It wires an Ory Network integration into the user's own application, following the template patterns from ory/integrates. The skill is meant for when a user wants to add an Ory integration to their app, and an Action webhook handler is an example of such an integration.